A program can process a message earlier than its protocol allows, for example before the state transition that should gate it. To catch this, an auditor needs two values per message or input type: the first state where the code actually handles it and the first state where handling is permitted. Any difference between them counts as a finding. This comparison is step 4 of the early reachability audit, which is stage 2 of the attack-surface-analysis skill in the Claude Security plugin for Claude Code.